Understanding an unfamiliar system, rather than completing a line of code, was the help that junior engineers needed at one Italian payments company. Autocomplete-style AI coding tools had been tried there earlier, yet their use stayed in pockets and left that need unmet. Anthropic's case study attributes the diagnosis to Satispay CTO Fabio Rapposelli, who said a junior engineer facing an unfamiliar service "needs help understanding the system, not help finishing a line of code."